**First run of our SIEM integration returned zero Security posture activities. I expected the current state of every control. Is something broken?**

Not necessarily, because an empty `data` array is a valid response. The Compliance API Activity Feed holds changes, and only those made since it began recording these activities for your organization. Until someone makes or changes an attestation (a recorded statement about a security control), a request filtered on `org_security_control_attestation_updated` has nothing to return.

To confirm the integration works:

1. Check that your organization is one that has Security posture activities.
2. Ask someone to attest to a control.
3. Wait a while, then send the same request again.